**Copying the same baseline into every policy**

Stefan administers a Claude apps gateway with separate policies for backend engineers, contractors and everyone else. Only the first policy that matched a developer applied, so he pasted the company-wide baseline into each one. Whenever the baseline changed, he had to edit every copy.

Claude Code 2.1.316 (October 31, 2026) added a gateway setting that removes the need for copies, `managed.policy_mode: layered`. Under it, every policy that matches a developer applies, not only the first. Each matching policy is merged over the ones listed below it.

Order therefore decides the result. Stefan sets `managed.policy_mode` to `layered`, puts the baseline that matches everyone at the bottom of the list, and places the narrower policies above it. A backend engineer then gets the baseline with the backend policy merged over it.